`beta_managed_agents_session_refusal` and `beta_managed_agents_session_refusal_stop_details` are the two definitions that describe refusals in Claude Managed Agents. Both are found under `beta/sessions/events` in the Claude API reference, which is a beta path. They cover the refusal data for a session whose turn was declined, an outcome that the `session.status_idle` event reports.

```text
beta/sessions/events
  beta_managed_agents_session_refusal
  beta_managed_agents_session_refusal_stop_details
```